A developer following older instructions may look for a "Connect" button after running `mcp dev mcp_server.py` with the Python MCP SDK. That button belonged to version 1 of the browser tool. To connect to an MCP (Model Context Protocol) server now, the developer turns on the switch on the server's card, which is how connecting works in MCP Inspector version 2.